Load-testing a floor-plan generator left a developer with several hundred throwaway Claude agent runs. Every command executed on her company's own servers, and she assumed the records of those runs would clear themselves once each job ended.

They don't expire with the job. Her setup is a self-hosted sandbox in Claude Managed Agents (beta), where a worker process on her infrastructure carries out the agent's tool calls while Claude runs on Anthropic's side. Each run is a session, and sessions are stateful resources: a transcript persists until you delete it, including when the tools ran in a self-hosted sandbox. If she wants the test transcripts gone, her cleanup step must delete them.

Managed Agents sessions are also not eligible for zero data retention (ZDR). The sole exception is self-hosted Managed Agents under Legacy ZDR.